Marta has been hired to add customer support to a furniture retailer's iPhone app. She wants shoppers to be able to type to an agent, talk face to face, or book a call for later, and she would like working Swift to start from.

A starting point exists in Anthropic's knowledge-work-plugins GitHub repository. Its partner-built Zoom plugin, a Claude plugin for planning, building and debugging Zoom integrations, has a contact-center skill, and that skill includes an example file titled "iOS Service Patterns" at `skills/contact-center/ios/examples/service-patterns.md`. The file holds Swift patterns for the Zoom Contact Center iOS SDK in five parts: context setup, chat, video, scheduled callback and video rejoin. Marta's three needs map to the chat, video and scheduled callback parts, and the context and rejoin parts cover the setup and the return to a video session.